A four-person team building a recipe app can't agree on an assistant, because nobody works the same way. Tomás lives in the command line, Aiko writes everything in Visual Studio Code, Ben uses a JetBrains IDE, and Hana often works from a browser or a desktop application.

They can all use Claude Code, Anthropic's agentic coding tool that reads a codebase, edits files and runs commands. Claude Code is available in five places: the terminal, Visual Studio Code, JetBrains IDEs, the Claude Desktop app, and the web. Tomás runs it in his terminal, Aiko uses it in Visual Studio Code, and Ben uses it in his JetBrains IDE. Hana picks either the web or the Claude Desktop app. Nobody on the team has to give up a preferred working environment to use Claude Code.